`agent_with_overrides` is a form of the `agent` field in a Claude Managed Agents session request (beta `managed-agents-2026-04-01`). It lets one session override the agent's `model`, `system` or `tools`, and the override applies to that session only. Those three fields are normally defined at the top level of `POST /v1/agents`. A session needs an agent that already exists, so the agent is always created first. A session that takes the agent's tools as they are refers to it in one of two ways:

```json
"agent": "agent_abc123"
```

```json
"agent": {"type": "agent", "id": "agent_abc123", "version": 1}
```